**Returning to a quiet Slack thread**

A person who comes back to an `@Claude` thread after it has gone quiet still finds the conversation there, and replying picks the session up again, provided the session is still being kept. What doesn't stay around through the lull is the sandbox where the work ran. Claude Tag releases a session's sandbox once its thread has been inactive for a period.